Your firewall may have to keep blocking inbound traffic from Anthropic's IP addresses while your team wants Claude to use a Model Context Protocol (MCP) server behind it. Both conditions can hold if the connections start from inside the network. An MCP tunnel works that way, and being unable to allow inbound traffic from Anthropic's IP addresses is one of the reasons to use it. Note the status before planning: research preview on Claude Platform, available in Claude Enterprise.